**Prerequisites for server-managed settings in Claude Code?**

There are three, covering plan, role and network:

* Your organization is on a Claude for Teams or Claude for Enterprise plan.
* You hold the Owner or Primary Owner role in the Claude organization. That role is needed both to view the configuration and to edit it.
* There is network access to `api.anthropic.com`.

Server-managed settings are the Claude Code configuration that an organization defines in the claude.ai console and that clients fetch from Anthropic's servers. Device management infrastructure is not on the list of requirements, since the feature works without it.